Before writing code that reads Claude rate limits, check the account type. Someone whose company has a Claude Console organization can work with that organization. Someone on an individual Console account has a step to finish first, which is setting up an organization at `platform.claude.com/settings/organization`, because an individual account can't create an Admin API key. For an organization on the claude.ai Team plan, the Admin API isn't available. These rules decide who can call the Rate Limits API, which is part of the Admin API.